**Runbook: after your Claude Enterprise seats flip to the usage-based seat**

Use this runbook once Anthropic has converted your Standard and Premium seats to Claude Enterprise seats. Users may have been unable to access Claude during the transition itself, so wait until the migration is complete before starting.

**Step 1. Have everyone sign out and in.** The Primary Owner, Owners and Users should all log out and log back in, which refreshes the experience and ensures that legacy settings are not cached.

**Step 2. Leave seat issuance alone.** The seats were converted in place. You do not need to send new invites or remove and re-add anyone.

**Step 3. Verify four things.**

| Check | Location | What to confirm |
|---|---|---|
| Seat counts | Organization settings → Billing | The number of Claude Enterprise seats matches your expectations |
| Assignments | Organization settings → Members | A spot-check shows users assigned the Claude Enterprise seat |
| Budget caps | Organization settings → Usage | Org-level and individual spend caps carried over |
| SCIM mappings | Your SCIM group mappings, if SCIM is in use with group mappings enabled | Group assignments reference the new seat type |

**Step 4. Recognize the expected differences.** Some changes are part of the migration and are not faults. Seat type labels now say Claude Enterprise in place of Standard or Premium, and billing line items carry the new Claude Enterprise seat name. SCIM group mapping labels are the item that may need your attention, because they may require updating after the conversion.